A symphony orchestra's lone developer is mocking up test fixtures for a viewer of staff claude.ai chats and keeps giving files and drafted documents the same fields. Their shapes differ.

In Anthropic's example response for the Compliance API's Get chat messages endpoint (Claude Enterprise organizations only), each message has `id` (`claude_chat_msg_...`), `role`, `created_at` and a `content` array of blocks like `{"type": "text", "text": "..."}`. File entries give `id`, `filename`, `mime_type`, `size_bytes` and `md5`, and the `files` entry adds `created_at`. Artifact entries, the versioned documents Claude wrote, look like this:

```json
{
  "id": "claude_artifact_01HqRsTuVwXyZa2BcDeFgH4J",
  "version_id": "claude_artifact_version_01KmNpQrSt3UvWxYz5AbCdEfG",
  "title": "Dashboard Requirements Draft",
  "artifact_type": "text/markdown"
}
```

The viewer should label a file by `filename` and an artifact by `title`. The fixtures should also cover `null` for `files`, `generated_files` and `artifacts`, which the example omits.